Python code that needs to change how the Anthropic SDK traces Claude API calls does so on the client itself. A dict adjusts the OpenTelemetry behavior, using keys such as `tracer_provider`, `traces` and `conversation_id`, while the value `False` leaves that client without spans. Both forms go to one option of `Anthropic(...)`, named `open_telemetry`.

```python
from anthropic import Anthropic
from opentelemetry.sdk.trace import TracerProvider

provider = TracerProvider()

traced = Anthropic(open_telemetry={"tracer_provider": provider})  # dict form
untraced = Anthropic(open_telemetry=False)                        # False form
```